A dive shop's trip planner gave its Claude agent the tide table for the wrong harbour. Writing the undo, the developer copied the attach call, which puts the session ID first, and now wonders where each identifier belongs when taking something away.

In Claude Managed Agents, every file attached to a session (one run of an agent) is a resource with its own ID, prefixed `sesrsc_`. Detaching in the Anthropic Java SDK uses that resource ID as the first argument to `delete`. The session ID moves into the params object, set with `.sessionId(...)` on `ResourceDeleteParams.builder()`.

```java
import com.anthropic.models.beta.sessions.resources.ResourceDeleteParams;

client.beta().sessions().resources().delete(resource.id(), ResourceDeleteParams.builder()
    .sessionId(session.id())
    .build());
```

The `resource` value is what `client.beta().sessions().resources().add(...)` returned when the tide table was attached. If the planner did not keep it, `client.beta().sessions().resources().list(session.id())` returns the attached resources along with their IDs.